Writing a unit test for a cost calculator, a developer of a community-newsletter tool needs known prices and a known total for the case where one Claude model declines and another answers.

Anthropic's refusal and fallback pricing example supplies them. It uses $4 USD per million input tokens for Claude Opus 5.5, which refuses before any output. For Claude Opus 4.8, which answers, it uses $5 per million input tokens and $25 per million output tokens. In Python:

```python
refusal = 20_000 * 4 / 1_000_000        # $0.08, if billed
retry_input = 20_000 * 5 / 1_000_000    # $0.10
retry_output = 1_000 * 25 / 1_000_000   # $0.025
```

The total is $0.205 with a billed refusal and $0.125 without. The input is uncached and assumed to count the same on both models.